Marketing director Oluwaseun is curious about what her staff produce with Claude. Beyond how much they make, she wants to know what formats the output takes, and she asks her analyst for a breakdown covering last Friday.

The analyst uses Get Artifact Activity, one of the Claude API's organization analytics endpoints. It returns artifact-creation activity for a given day, broken out by MIME type. A MIME type is a label that identifies the format of a piece of content, so the breakdown separates the artifacts created that day according to format.

```
GET /v1/organizations/analytics/artifacts
```

The endpoint describes the creation of artifacts, and its scope is a single day. That suits the Friday question directly. If Oluwaseun later asks about a whole week, the analyst would gather the figures one day at a time and combine them.